**Q: I run Claude Code in auto mode and just enabled the sandbox mid-session. I assume it's all live and I can keep going?**

Restart first. If you use auto mode, the permission mode in which a classifier reviews Claude's actions, you should restart Claude Code after turning Bash sandboxing on. The restart matters for the network side of the sandbox. Bash sandboxing limits which websites and servers Claude's shell commands can connect to, and after the restart Claude can list the websites and servers a command needs. So the order for auto mode users is to turn sandboxing on, restart Claude Code, and then continue working.